**My plan for priming Claude's prompt cache is to send a dummy question and throw away whatever comes back. Is there a cleaner way?**

There is: set `max_tokens: 0` on the Messages API request, and there will be no answer to discard. The API reads your prompt into the model, writes a cache entry at any `cache_control` breakpoint, and returns immediately without generating output. This technique is called cache pre-warming.

Your dummy question shrinks to a placeholder user message. Any string with non-whitespace content will do, for example `"warmup"`. The model reads it but never answers it.

Such a request is rejected with an `invalid_request_error` if it sets `stream: true`, extended thinking (`thinking.type: "enabled"`), structured outputs (`output_config.format`), or a `tool_choice` of `{"type": "tool", ...}` or `{"type": "any"}`.